**Q: My grading model replies in paragraphs, and I can't total them into a score for my Claude eval. Is there a better way?**

Use structured outputs. The grading model is an LLM judge, and its decision on a single answer is called a verdict. A verdict only helps you when it arrives in a shape that your code can count. With structured outputs, you include a JSON schema in the request, and the response has to match it. A JSON schema describes which fields the JSON may contain and what values each field can hold. In Claude Academy's example eval for the fictional consultancy Meridian, the schema limits the `verdict` field to `correct`, `incorrect`, or `unknown`, so code can tally the results.